When may an application send a second summary request while the first was running beside a Claude API conversation? Only after the first has ended in one of two ways: its block replaced the messages it covered, or it failed. A response counts as failed if its `stop_reason` is not `"compaction"`, because no summary was produced, and in that case every message in the history stays where it is. This one-at-a-time rule belongs to background compaction, which Claude Platform offers in beta under the header `compact-2026-09-04`.